**Environment exists, `ant` worker is polling, agent ID in hand. What's the Python to get work flowing?**

Two calls do it in Claude Managed Agents (beta). The first creates a session that pairs your agent with the `self_hosted` environment. The second sends the task to that session as a `user.message` event whose content is a text block. On the Claude API, run both from your own machine with your Claude API key, and keep that key off the worker host, where the agent's tool calls could read it.

```python
import anthropic

client = anthropic.Anthropic()

session = client.beta.sessions.create(
    agent=agent_id,
    environment_id=environment_id,
)

client.beta.sessions.events.send(
    session.id,
    events=[
        {
            "type": "user.message",
            "content": [
                {"type": "text", "text": "List the files in your working directory."},
            ],
        },
    ],
)
```

Anthropic enqueues the session as a work item. Your worker claims it and runs each requested tool call locally.